The agent writes the program, yet you keep influence over how it proceeds. In Claude Managed Agents (beta), the way work is split among agents and the response to a failed agent are examples of things you can steer. Ending the job is done by asking the agent to stop it. The job being steered or stopped is a workflow run, one execution of an agent-written program that runs many agents.